A session export file is the unencrypted zip of a user's Claude Desktop data produced by Claude Desktop on 3P, the desktop app on a third-party inference provider. The import wizard on another device can import it when that device has the same operating system and the same organization. Both devices need Claude Desktop 4.23118.0 or later. The file can't be imported if an admin limits import to specific organizations.